Because the executor model's prompt always holds the advice in plaintext, an application does not need separate caching logic for the two result variants of the advisor tool (beta, Claude API). The client may see the advisor model's guidance as readable `text` or as `encrypted_content`, yet what the executor processes is the plaintext in either case. Executor-side caching, done by placing a `cache_control` breakpoint after the `advisor_tool_result` block, works the same way for each.